**Accumulator helpers: what all seven SDK languages share and where they split**

Accumulator helpers assemble event deltas, the live text previews of Claude Managed Agents (beta), so that application code does not track the content-block `index` itself. C# and Go spell that field `Index`. Beyond this common job the helpers fall into two groups. Go, Java, Ruby, and C# also key the accumulating preview by the event's `id`, written `ID` in C# and Go. Python, TypeScript, and PHP leave the keying to the developer, who keeps a map and folds each delta into the entry for its `id`.